**We have teams on Claude Platform on AWS and on Claude Models on Google Cloud (Anthropic managed). What does getting started with EFS involve on those two?**

The outline is the same on both. You turn on Enterprise Frontier Safeguards (EFS, in beta) for a workspace, and you choose that workspace's storage and key. The storage is customer-owned storage, meaning a bucket in your own cloud account, and the key is the encryption key that encrypts the bucket.

Have the bucket in your plan from the start. On both Claude Platform on AWS and Claude Models on Google Cloud (Anthropic managed), EFS requires your bucket for Sealed Safety Data (encrypted prompts, responses, and model reasoning) and also for Transcripts and Safety Cases.